Prompt and skill refactoring appears among the recommended changes to scaffolding, the prompts, skills and tools around the model, for Claude Fable 5. The work consists of reviewing what you already have and considering the removal of older instructions. The test for each one is a comparison: if Claude Fable 5's default performance is better without the instruction, it is a candidate for deletion. Skills developed for prior models are often too prescriptive and can lower output quality.